An operations manager at an events company runs a long setup routine that touches several connected systems, and steps get skipped whenever someone rushes. He wants Claude to follow one method each time. Anthropic's "The Complete Guide to Building Skills for Claude" calls this category workflow automation: skills for multi-step processes that benefit from consistent methodology, including coordination across multiple MCP servers, which supply tool access.

Four techniques characterize the category: a step-by-step workflow with validation gates, templates for common structures, built-in review and improvement suggestions, and iterative refinement loops. For a working model, the guide names the skill-creator skill, described as: "Interactive guide for creating new skills. Walks the user through use case definition, frontmatter generation, instruction writing, and validation."